**Q: I'm new to in-house work. Why does the commercial-legal plugin want to know whether we're buying or selling?**

The reason it gives is that "The answer changes every playbook position." The playbook is your team's set of contract positions, and the commercial-legal plugin in Anthropic's claude-for-legal GitHub repository keeps it in a practice profile written by the cold-start interview. That profile splits the playbook in two.

Sales-side means your company sells its products or services. It is the vendor, and the contract is usually on your own paper, meaning your template. Purchasing-side means your company buys from third-party vendors or suppliers. It is the customer, and the contract is usually on the counterparty's paper.

At the top of the playbook, an "Active side" line records sales, purchasing or both.